**Does the Claude Code native installer clean up old versions, or do they pile up?**

*Curious what stays in `~/.local/share/claude/versions/`, especially since mine is on a shared mount.*

The native installer prunes that directory by itself. It keeps the version the launcher points to, any version that a session on the same machine is running, and the two newest versions. Everything else can be deleted. Note the "same machine" condition: when the directory is on shared storage, a session on a different machine may be running a version that gets removed, and it loses its binary. Using a custom launcher changes the behavior. Claude Code then retains every installed version, and cleanup becomes your job.